**The account already belongs to another link**

After two real-estate listing companies merged, an engineer tried to connect the shared AWS account to the new team's Anthropic organization. He has tried four times and gets the same refusal each time.

The refusal is “This account is already linked somewhere else”, from Claude Platform's Verification Portal. A cloud account, whether an AWS account, a Google Cloud project or an Azure subscription, can be linked in just one place at a time. More attempts won't change the result.

His first step is to check whether another of the company's organizations holds the link, such as one set up before the merger. If the account needs to move, he contacts the Anthropic account team or Anthropic support. A useful request includes the organization's name, the account's ID and the exact message.